# Following the IDs: Where Each EKS Federation Value Is Created and Used

Setting up Workload Identity Federation (WIF), which lets an EKS pod trade its projected Kubernetes token for Claude API access, produces several identifiers. This field guide traces them.

**Origin.** Open the Workload identity page of the Claude Console (`platform.claude.com/keys/workload-identity`), click **Connect workload**, and pick the **AWS** tile. The wizard creates the issuer, the service account and the federation rule. Teams that use the Admin API send the same issuer and rule values.

| Value | In the federation rule | In the pod environment |
|---|---|---|
| Issuer, `fdis_...` | `issuer_id` | Not set |
| Service account, `svac_...` | `target: {"type": "service_account", "service_account_id": "svac_..."}` | `ANTHROPIC_SERVICE_ACCOUNT_ID` |
| Workspace, `wrkspc_...` | `workspace_id` | `ANTHROPIC_WORKSPACE_ID` |
| Rule, `fdrl_...` | The rule itself | `ANTHROPIC_FEDERATION_RULE_ID` |

Besides those IDs and its `match` block, the rule carries `name`, `oauth_scope` (for example `workspace:developer`) and `token_lifetime_seconds` (for example 3600). The pod needs two further variables, `ANTHROPIC_ORGANIZATION_ID` and `ANTHROPIC_IDENTITY_TOKEN_FILE`, the latter being the path of the projected token.

**First consumer: the SDK.** Once all five variables are present, the Anthropic SDK finds them by itself. In Python, `client = anthropic.Anthropic()` is the entire setup.

**Second consumer: a manual check.** The same five variables drive a direct exchange from inside the pod. The token file's contents become the `assertion`:

```bash
JWT=$(cat "$ANTHROPIC_IDENTITY_TOKEN_FILE")

curl -sS https://api.anthropic.com/v1/oauth/token \
  -H "content-type: application/json" \
  -d @- <<JSON
{
  "grant_type": "urn:ietf:params:oauth:grant-type:jwt-bearer",
  "assertion": "$JWT",
  "federation_rule_id": "$ANTHROPIC_FEDERATION_RULE_ID",
  "organization_id": "$ANTHROPIC_ORGANIZATION_ID",
  "service_account_id": "$ANTHROPIC_SERVICE_ACCOUNT_ID",
  "workspace_id": "$ANTHROPIC_WORKSPACE_ID"
}
JSON
```